`BetaAnalyticsContextWindow` is a string enumeration in the beta organization Analytics API of the Claude platform. It names a context window range and accepts exactly two values: `"0-200k"` for the lower range and `"200k-1M"` for the upper range. The `k` is lowercase in both strings, while the `M` in the second is uppercase.

```
BetaAnalyticsContextWindow = "0-200k" or "200k-1M"
```